**Keeping the whole 1M window in gateway terminal sessions**

On Claude Code v2.1.334 and later, terminal sessions signed in to a Claude apps gateway get a 1M window on supported models, such as Opus 4.7 and Sonnet 5, yet compact near 400K tokens. An administrator who wants developers to retain the full window changes the managed policy. The place to edit is the policy's `cli` block (or `code`, if the file uses that key), and the thing to add is the organization's `modelSettings` entries.